**Q: We deployed the Claude for M365 add-in over Bedrock direct to the finance group only, so only finance can use the AWS role. Correct?**

A: No. The users and groups chosen at deployment decide who receives the manifest, not who can assume the role. The role's trust policy accepts any ID token that Microsoft Entra ID issues in your tenant for the add-in's application ID, and Entra ID makes an application available to all tenant users by default. Any user in the tenant who has the role ARN, which is not a secret, can therefore invoke Claude models at your AWS account's expense.

The exposure is model spend, not access to your data, because the role the setup wizard creates grants only `bedrock:InvokeModel` and `bedrock:InvokeModelWithResponseStream`. To narrow it, require assignment on the enterprise application in Entra ID.